When a fetched PDF arrives untruncated despite a token cap on the Claude API's web fetch tool, or when input tokens for a text page differ slightly from the configured number, the cap is working as designed. Binary content, PDFs included, is exempt from it, and for text the figure is a close estimate that can be off by a small amount. The cap in question is the tool's `max_content_tokens` parameter.